**Slack admin here. Some users get "Claude can't work with you in this conversation" in our Grid-shared channels. What triggers it?**

Claude Tag shows that notice after checking the sender's workspaces in a channel shared across your Enterprise Grid. Two terms matter: a paired workspace is one connected to a Claude organization, and a person's home workspace is the one Slack lists as the workspace on their account. Any of three causes can produce the notice:

- The sender's home workspace is paired to a different Claude organization.
- The sender isn't in any of your paired workspaces, and another Claude organization is paired to a workspace in the Grid.
- The sender isn't in any of your paired workspaces, and Slack doesn't report a home workspace for them.